**Governance and escalation in the ai-governance-legal cold-start interview**

The ai-governance-legal plugin in Anthropic's claude-for-legal repository begins with a skill called cold-start-interview, a set of instructions under which Claude interviews an AI governance team and records how it works. Part 4 of that interview, "Governance and escalation," is allotted about 2 minutes and covers three topics.

The first is the team. Claude is told to ask how many people work on AI governance, and whether a dedicated AI ethics or responsible AI function exists or the work sits in legal, privacy or security. It also asks whether legal, procurement or IT owns the relationship with AI vendors, and whether a CISO, CPO or equivalent owns AI risk.

Escalation comes second. The skill names four situations that may need a more senior sign-off: a vendor AI agreement with training-on-data or liability issues, an AI use case that doesn't fit the team's use case registry, a regulatory gap that needs a decision, and a call above the user's authority. The user may answer with a name, with a role such as the GC or the Chief Privacy Officer, or with "I decide myself." That answer feeds every skill's routing logic. /use-case-triage, /vendor-ai-review and /reg-gap-analysis each check the escalation matrix before telling the user to hand something up, and this is how the plugin chooses between "you can handle this" and "loop in [X]." Claude also asks whether anything about AI went to the board or C-suite in the last year.

The third topic is external commitments. Here the questions are whether the company has signed voluntary AI commitments, adopted industry standards or published a customer-facing AI principles page, and whether it publishes an AI transparency report or has public AI principles.